`/usage` is a command in the Claude Code VS Code extension. Type it in the prompt box at the bottom of the chat panel, and a dialog opens with your plan usage or a session's cost. Which figures appear depends on how you signed in. A claude.ai subscription shows plan limit bars, while a sign-in without plan limits, such as an API key or a third-party provider, shows the session's cost and token usage.